A wrong fact written into CLAUDE.md, the configuration file of the privacy-legal plugin, carries through to every future output. That is the stated reason for checking a user's legal facts at setup time, when they are checkable, and before they are saved. The check covers deadlines, thresholds, jurisdictions, case names, statute numbers, rule citations and registration numbers. A conflict is surfaced with the tag `[premise flagged — verify]`, and the user is asked to confirm which version belongs in the profile. The instruction to Claude and its rationale come from the cold-start-interview skill in anthropics/claude-for-legal.